**Q: Quick check on `anthropic_beta_bedrock_agent`: the server name in my MCP toolset has to be one I've already listed under the agent's MCP servers, yes?**

Yes. `tools.mcp_toolset.mcp_server_name` is the name of the MCP server, and it must match a server name from the `mcp_servers` array. It is a string of 1-255 characters.

The attribute belongs to the Anthropic Terraform provider's resource for a Managed Agents agent on Amazon Bedrock, where the schema lists it as optional alongside `configs` and `default_config`. Its limit differs from the one on tool names: the `name` of an MCP tool in `tools.mcp_toolset.configs` is 1-128 characters.